A marketplace credential helper in Claude Desktop on 3P is an executable that prints a plugin marketplace's credential to stdout. A bare token is sent as the git password for `x-access-token`, which GitHub, GitLab, and Azure DevOps accept, and a `url` source gets `Authorization: Bearer <token>`. These lines are sent as a bearer header:

```text
authtype=Bearer
credential=<token>
```

For a host that needs a particular username, such as `x-token-auth` for Bitbucket Data Center or `gitlab+deploy-token-N` for a GitLab deploy token, the helper prints the following, which a `url` source gets as HTTP Basic:

```text
username=<user>
password=<token>
```